**Decision guide: add server capacity or narrow the workflow runs?**

Dynamic workflows (beta) let an agent on a self-hosted Claude Managed Agents server write a script that starts many agents in a background workflow run. The feature is on by default, and an agent whose multiagent type is `multiagent_20261001` can begin a run unprompted unless its definition turns workflows off. These questions help an operator choose a response to heavy use.

**Do runs frequently come close to 128 workflow agents working at once on a server?** That is the ceiling under the default `scheduler.max_concurrent_turns`, and regularly nearing it is the trigger for larger resources.

**If so, is the Files API in use?**

| Files API | vCPUs per server | Memory per server |
|---|---|---|
| Not used | 4 | 8 GiB |
| Used | 4 | 9 GiB (8 GiB plus 1 GiB) |

**Where is the server deployed?**

* *Kubernetes:* edit the server values file. Under `server.resources`, the CPU amount goes in `requests.cpu` and the memory amount goes in `limits.memory`.
* *Docker Compose:* the host is what you size, so choose a machine that supplies those vCPUs and that memory.

**Is cost the real concern?** Then use spending controls. Have clients set a session budget on every session whose agent has workflows, keeping in mind that each running agent finishes its current model request when the budget is reached, so a run can spend several times a small budget. Lowering `workflows.max_live_threads_per_run` and `workflows.max_live_threads` shrinks that overrun, and lowering `workflows.max_agents_per_run` makes each new run smaller. Those three settings belong in the settings file, and the change must be applied afterward.